Logging why advice never arrived requires two nested fields from the Messages API response. With the beta advisor tool, where an executor model asks an advisor model for guidance, the outer block keeps the type `advisor_tool_result` even on failure, so the check has to look one level down:

```json
{"type": "advisor_tool_result", "tool_use_id": "srvtoolu_abc123", "content": {"type": "advisor_tool_result_error", "error_code": "overloaded"}}
```

The cause is the string in `error_code`. The marker that identifies the block as a failure is the inner type, `advisor_tool_result_error`.